**Multi-script workflow (Claude Code plugins)**

A multi-script workflow is a Claude Code plugin command that orchestrates several plugin scripts and then has their outputs reviewed and reported. Each script runs through bash execution from `${CLAUDE_PLUGIN_ROOT}`, the plugin directory's absolute path. Anthropic's plugin-dev command-development reference recommends the pattern for complex plugin workflows with multiple steps, and illustrates it with a build, validate and test sequence:

```markdown
---
description: Complete build and test workflow
allowed-tools: Bash(*)
---

Build: !`bash ${CLAUDE_PLUGIN_ROOT}/scripts/build.sh`
Validate: !`bash ${CLAUDE_PLUGIN_ROOT}/scripts/validate.sh`
Test: !`bash ${CLAUDE_PLUGIN_ROOT}/scripts/test.sh`

Review all outputs and report:
1. Build status
2. Validation results
3. Test results
4. Recommended next steps
```